**Q: I heard Pelanor grew tenfold after building on Claude. That's revenue, right?**

No, the tenfold figure refers to customers. Anthropic's case study on Pelanor, which makes an AI-powered cloud cost management (FinOps) platform built on Claude, reports 10x customer growth in six months, from 5 customers to 50. Those customers spanned enterprises, government agencies and public companies. The case study gives no revenue multiple. It credits the rapid growth to a shift from static dashboards to intelligent analysis, in which customers learn about their cloud spending through conversations with Claude.